**The Claude Console gave me IDs starting with `fdrl_`, `svac_` and `wrkspc_`. Which goes where in my Kubernetes manifest?**

Each has its own environment variable. For Claude API Workload Identity Federation, set these next to `ANTHROPIC_IDENTITY_TOKEN_FILE`, which holds the path of the projected token:

```yaml
env:
  - name: ANTHROPIC_FEDERATION_RULE_ID
    value: fdrl_...
  - name: ANTHROPIC_ORGANIZATION_ID
    value: 00000000-0000-0000-0000-000000000000
  - name: ANTHROPIC_SERVICE_ACCOUNT_ID
    value: svac_...
  - name: ANTHROPIC_WORKSPACE_ID
    value: wrkspc_...
```

The `fdrl_...` value identifies the federation rule, `svac_...` the Anthropic service account, and `wrkspc_...` the workspace. Replace the zeros with your organization's UUID. `ANTHROPIC_WORKSPACE_ID` is required when the federation rule covers multiple workspaces.